Judge selection in a Claude Platform eval has to account for self-preference, the tendency of an LLM judge (a grading model) to favour outputs like its own when it shares a family with a model under test. The exact model being tested should not serve as its own judge. For close calls, two options are worth considering: a judge drawn from a different model family, or a small jury of several judges.